Lucia's tutoring nonprofit reached fewer students than its grant promised, and the spring attendance total never made it into any file. She needs to draft the report to the funder and fears Claude will paper over the gaps.

The `/grant-reporting` skill in Claude for Nonprofits, used in Claude Cowork, is built to flag them. When a report needs a figure or an explanation that isn't in the organization's documents, Claude adds a placeholder in brackets. It also asks Lucia for what the documents can't explain, such as why a result came in under the goal. Wherever a placeholder appears, she adds the missing figure or writes the explanation herself. Because a result fell short, she should also talk to her program officer before submitting the report, and the same applies when a budget line runs over.